**I prefer explicit wiring to defaults. Can I name the OpenTelemetry tracer provider right where I construct my Claude client in Ruby?**

You can. The Anthropic Ruby SDK reads a `tracer_provider:` key from the hash that you pass as `open_telemetry:` to `Anthropic::Client.new`:

```ruby
client = Anthropic::Client.new(open_telemetry: {tracer_provider: OpenTelemetry.tracer_provider})
```

The value in this example, `OpenTelemetry.tracer_provider`, hands the client the provider from the OpenTelemetry library. The same hash can carry other keys next to it, such as `traces: {content_mode: :content}`. One timing rule applies to tracing setup in general: register the tracer provider, for instance in an `OpenTelemetry::SDK.configure` block, before the first Claude API call that should be traced.